The owner's organization ID for a credential in a Claude Managed Agents (beta) sandbox is found in one of two ways. A Claude Code routine token belongs to the claude.ai organization that owns the routine. Switch to that organization and read **Organization ID** in claude.ai > Settings > Account, or ask the routine's owner. Don't test such a token, since a valid request starts a run. With any other key, call the Claude API from outside the sandbox and read the `anthropic-organization-id` response header.